An office manager at a small architecture firm already uses Claude inside her spreadsheets, slide decks and documents, and she wonders whether the same help has reached her inbox. It has. On December 16, 2026, Anthropic announced in a post titled "Advancing Claude for Microsoft 365" that Claude for Outlook was generally available on all paid plans. It joined three other Microsoft 365 add-ins: Claude for Excel, Claude for PowerPoint and Claude for Word.

The same post announced changes to two of those tools. Anthropic had redesigned redlining in Word, which is how Claude's edits appear as tracked changes, and had improved how Claude builds decks in PowerPoint. To get the Outlook add-in, the office manager can ask her admin to install it from the Microsoft 365 admin center, where Outlook has its own listing.